`limit=10` in a Python SDK call to the Usage and Cost Analytics API (beta) is a page size, not a cap on the result.

```python
import anthropic

client = anthropic.Anthropic()

rows = client.beta.organization.analytics.usage.list(
    starting_at="2026-09-01T00:00:00Z",
    ending_at="2026-09-08T00:00:00Z",
    time_bucket_width="1d",
    group_by=["model"],
    limit=10,
)
```

Iterating over `rows` can yield more than 10 rows, because the SDK fetches the remaining pages while the results are being read. The `ant` CLI handles pages the same way.